Vending-machine operators rely on an assistant whose tool places restock orders with a supplier. To keep a full transcript, the developer fetches the tool results after every single turn, assuming the call merely reads something that already happened.

It does more than read. On the tool runner in the Claude API's Python SDK (`client.beta.messages.tool_runner(...)`, a beta-namespace helper, here with `stream=True`), `runner.generate_tool_call_response()` executes the tools. It should run only after the turn's `stop_reason` is confirmed as `tool_use` or `pause_turn`, the two values that mean the turn continues. For any other value, such as `max_tokens`, the app stops and never makes the call for that turn.

```python
message = stream.get_final_message()
history.append({"role": "assistant", "content": message.content})
if message.stop_reason in ("tool_use", "pause_turn"):
    response = runner.generate_tool_call_response()  # runs the tools
    if response is not None:
        history.append(response)
```